Filing a support case with Google Cloud is an extra requirement for one kind of project that wants data sharing on Claude Models on Google Cloud (Google managed). Data sharing means that Anthropic can access the prompts sent to Claude Opus 5.6 and the responses that come back. The case asks Google Cloud to allow it, since the default in these projects is to block it. The projects affected are those under the protection of VPC Service Controls.